**Reading `in the test's store.set hook` in mod test output**

A failure from `claude plugin test` that contains a phrase like `in the test's store.set hook` points at a function that the test itself passed to `on`, here the one registered for `store.set`. In Claude Code's mod test kit, `claude-code/testing`, such output means the engine skipped that stub or hook and marked the test as failed. This is what happens when an `expect` assertion fails inside a stub or hook written as a plain function. The rule is stated for plain functions, not for async generators.